**Getting a label that code can parse**

A classifier needs Claude to return a label and then stop. The Claude Cookbook guide "Classification with Claude" achieves this in two steps with Claude Haiku 5.5. Its prompt asks for the label between `<category>` tags, and its request ends generation at the closing tag. Parsing code should not expect `</category>` in the output, because it is trimmed: a billing question comes back as `<category>Billing Inquiries`. The setting responsible is a stop sequence, passed to `client.messages.create` in the Anthropic Python SDK.

```python
stop_sequences=["</category>"]
```